**I was under the impression that ZDR applies to everything we send through the Claude API, Skills included. Have I got that wrong?**

Yes, for Agent Skills you have. A Zero Data Retention (ZDR) arrangement does not cover them. Two kinds of data fall under Anthropic's standard data retention policy instead: Skill definitions, meaning the folders of instructions, scripts, and resources that make up a Skill, and the execution data produced when Skills run.

ZDR eligibility is determined feature by feature on Claude Platform, and Agent Skills are listed as not eligible. Anthropic's API and data retention page shows the eligibility of each feature if you want to compare Skills with the others you use.